**My extraction code checks `block.type` and then loops over `block.content.content` straight away. A reviewer says I've skipped a check. Which one?**

You're missing the check on the inner `block.content.type`. Pulling a file ID from a Claude Messages API response after an Agent Skill has run takes two type tests. The outer block must be `bash_code_execution_tool_result`, and its `content` must be `bash_code_execution_result`. The loop over the output items comes after both. With the Python SDK:

```python
file_id = None
for block in response.content:
    if block.type == "bash_code_execution_tool_result":
        if block.content.type == "bash_code_execution_result":
            for output in block.content.content:
                file_id = output.file_id
```

The two names differ by one word, `tool`, so they are easy to conflate. This code handles the result types returned by current code execution tool versions, such as `code_execution_20260521`.